Filter controls on a dark surface are drawn here with translucent white at three strengths. Labels use `rgba(255, 255, 255, 0.7)`, borders of selects and date inputs use `rgba(255, 255, 255, 0.2)`, and their backgrounds use `rgba(255, 255, 255, 0.1)`. The text inside those controls is `--text-on-dark`, which is white. Dropdown entries get a solid fill from `--bg-header`, the dashboard header's color. All of these rules belong to the filter CSS in `/build-dashboard`, a skill of Anthropic's Data Analyst plugin.

```css
.filter-group select option {
    background: var(--bg-header);
    color: var(--text-on-dark);
}
```